**We originally deployed with the Kustomize overlay from the release archive, and we're on Helm 4 now. Does that change the sandbox chart reinstall?**

It adds one flag. When you reinstall the self-hosted Claude Managed Agents sandbox chart because GKE removed the Agent Sandbox `v1alpha1` API before you switched, pass `--server-side=false` to `helm install`:

```bash
helm install cma kubernetes/chart --namespace cma -f cma-values.yaml --wait --server-side=false
```

The flag is called for when both conditions hold: you use Helm 4, and the install was first made from the archive's Kustomize overlay. The other reinstall commands don't change. Use your environment's own namespace, release name, values files, and `--set` options, and note that Helm 4 must be 4.1.1 or later for the move to `v1beta1`.